**How the demo knows who is shopping**

A QA tester is scripting requests against the entertainment demo in Anthropic's anthropics/commerce-agents repository. She expects to send a user name with each call and cannot find where it goes.

In these examples the identity is fixed once, when the session begins. A storefront session starts by naming a profile from `data/users.json` through `POST /api/session`. A merchant session works differently: it binds to the one merchant that the process serves.

From then on, every request carries only the session id, in the `X-Session-Id` header. The routes read the principal, meaning the shopper or merchant the request acts for, from that id. Her script therefore picks a profile, calls `POST /api/session`, and sets `X-Session-Id` on each later request. To test as another shopper, she starts a session that names a different profile.